**Question:** Claude rushes through my scheduling puzzles even at the effort level I picked. What exact words push it to reason more?

**Answer:** Two phrasings ask for more adaptive thinking, the mode in which Claude decides per request how much to reason. If every turn in the conversation is a puzzle, put this in the system prompt, where it applies to all turns:

```text
This task involves multistep reasoning. Think carefully before responding.
```

If only one message is hard, leave the system prompt alone and end that user message with:

```text
Please think hard before responding.
```

The second form affects that turn only and leaves a cached prompt unchanged. Prompts are sensitive to exact words, so compare results with and without the line.